**Q: Does the TRES Finance plugin track what I use?**

According to its README, no. The README of the TRES Finance plugin for Claude Code states that the plugin collects "no usage telemetry." It says the plugin does not track which skills you invoke, which MCP tools you call, or your identity, and that it sends no analytics events.

The README also leaves room for change. Usage analytics may be reintroduced in a future release, as an explicit opt-in. If that happens, the README says it will be disclosed both in the README itself and in the plugin description before it ships.